**Q: If I pick a partner like Datadog as my provider in the Claude Console, do I have to look up its payload cap myself?**

You don't need to. When you select a partner platform as the **Provider** for an OpenTelemetry destination, the Console sets a content limit that the platform accepts. The content limit is how much prompt and response content each span can hold.

To set the value yourself while adding the destination:

1. Set **Span content** to **Full content**.
2. In the **Traces** section, open **Advanced**.
3. Set **Maximum content size in MB**.

The general default is 0.75 MB per span. Spans from the Anthropic SDK have their own option, `traces.max_content_bytes`.